**A failed hook in a folder without git**

Lucia, a technical writer, keeps a manual's source files in a plain folder that isn't a git repository. Her team added a script that is supposed to prepare a separate working area for Claude Code background jobs. One afternoon the script fails, and she finds that the job edited her original files.

The script is a `WorktreeCreate` hook, and the result follows from how Claude Code's `worktree.bgIsolation` setting works. With its default value, `"worktree"`, Claude Code blocks `Edit` and `Write` under a background session's current directory until the session calls the `EnterWorktree` tool. Outside a git repository, a `WorktreeCreate` hook that fails releases that block, and the session can edit the working directory in place.

In Lucia's folder, a failing hook therefore doesn't leave the session locked out. This release applies specifically outside a git repository.